Will $100 USD a month be enough? A developer with a Claude Max plan asks this while designing a tide-and-weather briefing for a sailing school. She hasn't decided whether to regenerate the briefing every five minutes or twice a day, and she hasn't picked a model.

Those two open questions are the ones that matter most. The monthly cost of a Claude API application depends mainly on the model chosen and on how often the application runs. A five-minute schedule means 288 runs a day compared with two, so the schedule deserves as much thought as the model.

She can check pricing for the models she is considering and choose one that fits the task. After launch, the Cost page in the Claude Console, `platform.claude.com/spending/cost`, tracks actual spend, which she can compare with the $100 USD credit included with Max.